A logistics startup runs its route-planning backend in a language for which the team has installed no client library, so a developer writes the HTTP calls to Claude Managed Agents by hand. The first question is what every request must carry before it can do anything useful.

Every Managed Agents endpoint requires two basics: an `anthropic-version` header, for example `2026-10-21`, and an API key. The key can travel in either of two places:

```
anthropic-version: 2026-10-21
x-api-key: <key>
```

```
anthropic-version: 2026-10-21
Authorization: Bearer <key>
```

The SDK releases that send `anthropic-version: 2026-10-21` use the Bearer form, so a developer comparing hand-written calls with SDK traffic will find the key under `Authorization`. Managed Agents is in beta, and its endpoints also require an `anthropic-beta` header.